Lucía is designing three related add-ons for the Model Context Protocol (MCP). She wants to declare that the second needs the first, bundle all three under one name, and announce how they change the schema. She has read the extensions framework twice looking for the right fields.

SEP-2133, the MCP extensions proposal created 2025-01-21, deliberately supplies none of these. It has no mechanism for extensions to advertise schema modifications. It does not say whether or how extensions depend on specific core protocol versions or on other extensions and their versions. It also defines no profiles, meaning a way of grouping extensions. The proposal calls this list incomplete.

These topics were deferred so an initial extension structure could get off the ground, and they may be added later. Since SEP-2133 is a historical record, Lucía should check the current MCP specification and its changelog.